The owner of a locksmith shop gets most of his customers from people looking for help nearby on Google. He wants to know what they typed to find him and whether seeing his listing led them to phone, visit his website or look up the route.

His listing is a Google Business Profile, one of the account types that Windsor.ai for Social Media connects. This connector, found in the Claude marketplace, can report six things for such a profile: Search and Maps views, search keywords, calls, website clicks, direction requests and reviews. Search keywords speak to his first question. Calls, website clicks and direction requests speak to the second, and Search and Maps views show how often the listing was seen. He adds the connector to Claude, connects the profile and asks for these reports.